**Is reviewing the code enough between sessions?**

Reading the code alone can miss breakage that an earlier session left behind, whereas exercising the application in a browser catches it. An agent that resumes work on a web app on its third session, for example, should test the whole flow before building anything new. Verifying only after implementation leaves that gap open. For multi-session agents using the Claude API computer use tool, the recommended practice is therefore end-to-end verification at the start of every session.